The organizer of a film festival wires up a scheduling assistant in a no-code automation tool, filling in each HTTP step by hand. One step should follow a single subagent as it drafts the Saturday lineup, but it returns 404 even though the session ID and thread ID were checked twice.

Claude Managed Agents gives each session thread its own Server-Sent Events stream:

```
GET /v1/sessions/{sid}/threads/{tid}/stream
```

The thread endpoints are beta-gated. A request that lacks the managed-agents beta header is answered as though they don't exist, so the result is a 404 that looks like a bad URL. The fix is to add that header to the HTTP step. A wrong path or a wrong ID also produces a 404 on the stream URL, so if the header is present and the error persists, confirm that the path ends in `/threads/{tid}/stream`.